`MaxTokens` serves the Anthropic Go SDK as the basis for a duration estimate on non-streaming Messages requests. Before sending such a request, the SDK uses the value to work out how long it could take. An estimate above 10 minutes stops the call, so the request is never sent to the Claude API. The caller gets this error instead:

```
streaming is required for operations that may take longer than 10 minutes
```